An error body from the Canopy API keeps its fields one level down, inside an `error` object, instead of at the top level. Two strings are mandatory there, `code` and `message`. Extra information can go in `details`, an optional record whose values are of unknown type. The Canopy build plan, which describes a project management app in Anthropic's archived `riv2025-long-horizon-coding-agent-demo` repository, calls this Zod schema `ErrorResponseSchema` and defines its nested object as follows:

```typescript
error: z.object({
  code: z.string(),
  message: z.string(),
  details: z.record(z.unknown()).optional(),
}),
```